Twenty-five, 64 and 1,000 are three thread counts that are easy to mix up in Claude Managed Agents (beta). The two larger ones belong to a dynamic workflow run, an agent-started job with many pieces: 64 threads working simultaneously (today's figure, not promised by the API) and 1,000 across the run's life (the count might still pass it). The smallest covers a session's other subagent threads, idle ones included until archived, and leaves out advisor threads and workflow run threads. That 25 is the session's child thread maximum.